# `SubagentStart` input in Claude Code

`SubagentStart` hooks, which run when a subagent is spawned or resumed or an in-process teammate handles a new message, get two fields beyond the common hook input. `agent_id` is the unique identifier for the subagent. `agent_type` is the agent name, the same value that the hook's matcher filters on.

```json
{
  "session_id": "abc123",
  "transcript_path": "/Users/.../.claude/projects/.../00893aaf-19fa-41d2-8238-13269b9b3ca0.jsonl",
  "cwd": "/Users/...",
  "hook_event_name": "SubagentStart",
  "agent_id": "agent-abc123",
  "agent_type": "Explore"
}
```